**The one stop where cut-off text stays off the screen**

When the last response of a long turn ends inside a block, an app is generally free to show the user what was written so far, reading it from the block's stream events or from `incomplete_content`. One stop is excluded from that permission. The same stop also forbids executing whatever tool calls the response contains. Both restrictions belong to responses whose `stop_reason` is `refusal`, in Resumable Messages on the Claude API (beta, sent with the `resumption-2026-10-08` header).